**I mixed up my IDs. Which one is the tunnel and which is the certificate?**

Bit embarrassing: my notes have one string starting `tcrt_` and another starting `tnl_`, unlabelled, from our MCP tunnel setup.

**Answer:** An example response from the Claude Admin API's Get Tunnel Certificate endpoint shows how they line up. The certificate's `id` is `tcrt_01JmWq4ZxnBvR7tKpY2sLdH9`, and its `tunnel_id` is `tnl_01Hx9Kp2RtQvMn3sWbYdLcF8`. Going by that example, your `tcrt_` string is the certificate and your `tnl_` string is the tunnel. The same response has `type` set to `"tunnel_certificate"`. This Admin API endpoint is deprecated in favor of `/v1/tunnels` on the Claude API and will be removed after a migration window.